`claude_project_id`, `project_id` and `project_name` are the three fields that match project IDs to names in Claude Enterprise reports by project (beta, for organizations with access to project tags). The first comes from the Usage and Cost Analytics API report. The other two come from Get Chat Project Usage or Get Project Usage. Four SDK languages spell them differently:

| Field | Java | PHP | C# and Go |
| --- | --- | --- | --- |
| `claude_project_id` | `claudeProjectId` | `claudeProjectID` | `ClaudeProjectID` |
| `project_id` | `projectId` | `projectID` | `ProjectID` |
| `project_name` | `projectName` | `projectName` | `ProjectName` |